Tomás advises two clients whose staff make lots of decks and mockups in Claude. At the first, a designer keeps running out of usage midweek. At the second, the controller wants a ceiling on what this work can cost.

The answer depends on the plan. Decks and designs are Claude artifacts. On Team and seat-based Enterprise plans, artifact usage draws from each user's seat usage limits, including session and weekly limits, and admins can purchase usage credits for users who need more. The first client is on Team, so usage credits help the designer.

On usage-based Enterprise plans, artifact usage bills from the organization's consumption at standard API rates, and organization, group, and per-user spend limits apply. The second client is on that plan, so those spend limits give the controller a ceiling.